The QA lead on a mobile team tells her administrator that testers need only a couple of kinds of GitHub work from Claude, and she would like the available tools to match that.

The `toolsets` field covers this. It belongs to the GitHub entry in `managedMcpServers` for Claude Desktop on 3P (third-party) and lists the github-mcp-server toolsets to enable, separated by commas. The administrator names the ones the testers use:

```json
{
  "name": "github",
  "server": "github",
  "clientId": "<oauth-app-client-id>",
  "toolsets": "<first-toolset>,<second-toolset>"
}
```

If `toolsets` is blank, the bundled server's default toolsets are used. The separator differs from the neighboring `scope` field, which takes a space-separated list.